**IP allow list inheritance and the Claude GitHub App**

IP allow list inheritance for installed GitHub Apps is a GitHub Enterprise Cloud setting that covers the requests the Claude GitHub App makes as an installation. It doesn't cover requests that the app makes on behalf of your users. For that reason, an organization that restricts access by IP address needs two things for Claude Code's Code Review and its cloud sessions in Anthropic-hosted environments: inheritance enabled, and a separate allow list entry for Anthropic's outbound IP addresses.